**Issuer** is a field of the Tunnel OAuth configuration, the Claude Enterprise connector setting that stores OAuth URLs for an MCP server behind an MCP tunnel. It takes the `https://` issuer identifier that appears in the authorization server's metadata and in its tokens, for example `https://sso.example.corp:8443`. An internal value is acceptable. Claude uses the identifier for validation and makes no connection to it.